The `bundle_on_call` code tells a Claude Tag API caller that the targeted Bundle is part of the organization's on-call setup. It comes with status `400` and this message:

```text
bundle_id: the on-call bundle is edited in claude.ai
```

The refusal covers even a request that would change nothing, so edits to this Bundle are made in claude.ai. The Claude Tag API is a beta for Claude Enterprise organizations only.